Code written for Claude API version `2023-06-01` can be moved to `2026-10-21` by hand: install the SDK release that uses the new version or change the `anthropic-version` header, then fix whatever the breaking changes affect. An easier route exists, and it is a single command:

```text
/claude-api api-version
```

Anthropic names this command as the easiest way to upgrade. The upgraded integration should be tested against `2026-10-21` ahead of its release, and Amazon Bedrock calls to models numbered 4.6 or lower are left on their present API version.